`azure_ad_token_provider:` is the constructor argument of `Anthropic::FoundryClient` for Microsoft Entra ID, and it takes the place of `api_key:`. Either credential is passed together with `resource:`. The class is the Anthropic Ruby SDK's client for Microsoft Foundry and is part of the main `anthropic` gem. As an alternative to constructor arguments, the `ANTHROPIC_FOUNDRY_RESOURCE` and `ANTHROPIC_FOUNDRY_API_KEY` environment variables can be set.

```ruby
# resource and api_key hold your Foundry values
client = Anthropic::FoundryClient.new(resource: resource, api_key: api_key)
```